**Is there any reliability upside to letting a customer hold their bucket and key?** All I hear about is data location. Experienced platform engineer here, thinking about blast radius in Enterprise Frontier Safeguards.

There is one: a narrower reach when something fails. In Enterprise Frontier Safeguards (EFS), a failure of your platform's key or bucket affects every customer whose traffic uses them. A failure of a customer's own key or bucket usually affects only that customer. Suppose ten customers' traffic uses your bucket and an eleventh holds their own. A failure of your bucket hits all ten, while a failure of the eleventh customer's bucket usually stays with that customer. Note the word "usually": the containment is the typical outcome and not a guarantee.